**Q: My Zoom SDK app fails when it tries to join a meeting. What are the usual suspects?**

The troubleshooting table in the Zoom plugin for Claude (Anthropic's knowledge-work-plugins repository) lists two possible causes of a failed join.

The first is an invalid signature. The fix is to check how you generate the JWT, the signed token behind the signature. According to the table, `exp` (the expiry time) should be about 10 seconds after `iat` (the issued-at time), but `iat` can be up to 2 hours in the past.

The second is that the meeting was not found. In that case, verify the meeting number and confirm that the meeting hasn't already ended.